**Handoff memo: what changes once we start iterating**

To the team taking over the invoice-assistant eval:

The eval was set up with `/claude-api build-eval` and currently measures one version of our Claude app. Its `baseline` directory contains `results.jsonl` (scores, perf and tags for each case) and `traces/<id>_rep<k>.json` (a transcript for each case). Nothing is missing. Those two outputs are the runner's responsibility, and a baseline-only eval needs no more than that.

Your obligations grow on the day that a `v1/` appears, whether you create it by hand or `/claude-api hillclimb` does. A complete layout after an edit to one tool file looks like this:

```text
baseline/
  results.jsonl
  traces/
v1/
  results.jsonl
  traces/
  change.md
  change.patch
  lookup.before.py
  lookup.py
  summary.json    (optional)
```

Results and traces are required in both directories. `change.md`, `change.patch` and the before/after snapshot pair apply only to non-baseline variants such as `v1`. You can include or omit `summary.json` as you prefer.

Please don't treat a clean build as proof that the directory is complete. The report builder raises no error for forgotten non-baseline files. It produces a normal-looking report in which the Harness Changes panel is empty, so open that panel and check it yourselves.

Take care when generating `change.patch`. It is a unified diff of the harness files that you edited for the variant, and it has to be cut against the real source paths in our repository. If the tool lives at `src/tools/lookup.py`, that path belongs in the diff headers, not the path of the snapshot copy inside `v1/`.